**I've got previews working on my main Managed Agents stream, but where do I see a subagent's text as it's being written?**

Read that subagent's own thread stream. Claude Managed Agents (beta) has two stream endpoints, and both accept the `event_deltas[]` query parameter that switches on live previews:

- Session-level stream: `GET /v1/sessions/{session_id}/events/stream`
- Session thread stream: `GET /v1/sessions/{session_id}/threads/{thread_id}/stream`

A subagent's previews appear on the thread stream belonging to that subagent. Open the second endpoint with the subagent's `thread_id` and add `event_deltas[]` with the value `agent.message`. Previews are opt-in per connection, so having the parameter on your session-level stream doesn't enable them on the thread connection.